**The order in which MVB Bank built its Claude automation**

Anthropic's case study of MVB Bank describes a sequence in which governance came before any build.

1. **Deciding to build in-house.** MVB passed on third-party automation tools, which would have made business lines adapt to the tool and given a regulated bank another vendor to govern.
2. **Rebuilding infrastructure.** Joel Hawks, SVP of AI, Automation, and Data, began with the bank's cloud and data infrastructure, reasoning that AI is only as reliable as the data behind it.
3. **Setting governance.** Working with Information Security ahead of the first build, the team established that a person is always in the loop when AI is involved. Each "digital worker," meaning an automation that takes on routine manual work, received a confidence threshold set through testing. Results that fall short go to a person.
4. **Choosing a model.** The model had to fit those controls. MVB tested several and chose Claude because Anthropic's approach to safety matches the oversight a regulated bank works under.
5. **Moving from standalone to reusable.** The first digital worker served a single loan operations process. Once the team found that about 80% of the technical work is the same from one process to the next, it rebuilt its document-reading worker on Claude for reuse under the same governance wherever it runs.
6. **Finding where workers fit.** A second digital worker followed. It guides a team through mapping its process, spots possible improvements and recommends solutions from the technology and digital workers MVB already has.